Two places can supply the Claude API key to a self-hosted Claude Managed Agents server under Docker Compose: the `.env` file and the shell. When both set `ANTHROPIC_API_KEY`, the shell's value is used. Fixing a rejected key therefore means correcting `.env`, running `unset ANTHROPIC_API_KEY` if the shell defines it, and running `docker compose up -d` again. The sign that the Claude API refused the key is a `not_ready` readiness answer in which `upstream` is the `failed` check.